A support lead at an online furniture shop is told that the automated chat assistant on the storefront is misbehaving, but nobody can say how. Before assigning the ticket, she wants a short list of known failure types to sort the report into.

The Zoom plugin, a partner-built Claude plugin in Anthropic's knowledge-work-plugins GitHub repository, has such a list. Its virtual-agent skill includes a web troubleshooting page, `skills/virtual-agent/web/troubleshooting/common-issues.md`, that covers four common issues:

1. `window.zoomCampaignSdk` is undefined.
2. CSP (Content Security Policy) blocks the SDK.
3. A campaign is not triggering.
4. Third-party links misbehave, listed as third-party link behavior.

Each issue comes with two short points of guidance. She can match the symptom to one of the four headings and pass those points to the developer who takes the ticket.